**Lab exercise: assert the tool call count in two Python tests**

Both tests below send Claude a question about two cities through the Claude API's Python SDK and count the `tool_use` blocks (tool call requests) that come back. Set `ANTHROPIC_API_KEY` first.

```python
client = Anthropic()

tools = [{
    "name": "get_weather",
    "description": "Get the current weather in a given location",
    "input_schema": {
        "type": "object",
        "properties": {"location": {"type": "string"}},
        "required": ["location"],
    },
}]

def count_calls(model, tool_choice):
    response = client.messages.create(
        model=model,
        max_tokens=1024,
        tools=tools,
        tool_choice=tool_choice,
        messages=[{
            "role": "user",
            "content": "What is the weather in San Francisco and New York?",
        }],
    )
    return len([b for b in response.content if b.type == "tool_use"])

assert count_calls("claude-opus-5-6", {"type": "auto", "disable_parallel_tool_use": True}) <= 1
assert count_calls("claude-opus-5", {"type": "any", "disable_parallel_tool_use": True}) == 1
```

**Test one.** Only the `tool_choice` argument distinguishes this from an ordinary tool use request. With it, `claude-opus-5-6` is held to one call in the response although the question names two cities. The assertion uses `<=` because `auto`, the default type, forces nothing: a plain-text reply with zero calls is a legitimate outcome, and `== 1` would wrongly reject it.

**Test two.** Equality is safe here. Claude Opus 5 (`claude-opus-5`) supports forced tool use, and type `any` combined with the flag yields exactly one call.

**Extension.** Suppose the second test is pointed at a model without forced tool use. No count comes back, since that model returns a 400 error for `any`, and would do the same for `tool`. The repair is to send `{"type": "auto", "disable_parallel_tool_use": True}` and relax the check to `<= 1`, because the guarantee on such a model is at most one call.